**Q: I'm new to performance analysis. My manager wants to know why we differed from our benchmark: was it how we allocated, what we picked, or currencies? Does Omega Point's Claude connector have anything for that?**

The capability you want is Brinson attribution, and the Omega Point connector for Claude provides it. Omega Point describes it as measuring allocation, selection and currency effects versus a benchmark, which are the three pieces your manager asked about. It is listed separately from the connector's performance and risk attribution, which decomposes return and risk by factor, sector, theme, macro and crowding. For a comparison against a benchmark split into those three effects, ask Claude for Brinson attribution.